**`served_version_id`, `latest_version_id`, and `served_version_pinned` (Plugins API)**

`served_version_id` on a Claude Enterprise Plugins API plugin names the version that members are served, and `latest_version_id` names the newest version. Both values start with `pluginver_`. The boolean `served_version_pinned` reads `false` until the plugin is pinned and `true` from that point on. Two more identifiers sit on the same object: `id`, the plugin's own ID, which starts with `plugin_`, and `marketplace_id`, the ID of its marketplace, which starts with `marketplace_`.